# True or False: Five Claims About Claude Model Pricing

Rates below are in USD per million tokens (MTok).

**"Claude Fable 5.1 and Claude Fable 5 cost exactly the same."** False. Both charge $10 for base input, $50 for output, $12.50 for 5-minute prompt cache writes and $20 for 1-hour writes. Reading a cached prefix, billed as a cache hit or refresh, is $0.25 on Fable 5.1 and $1 on Fable 5. Claude Mythos 5.1 and Claude Mythos 5 split the same way.

**"Any organization can call a Mythos model."** False. Claude Mythos 5.2, 5.1 and 5 have limited availability. An organization must be verified through an Anthropic verification program, for example the Cyber Verification Program, and asks for access by applying to the one that matches its use case.

**"Claude Opus 5 has the same rates as Claude Opus 4.5."** True. Opus 5, 4.8, 4.7, 4.6 and 4.5 all list $5 input, $25 output, $6.25 and $10 cache writes, and $0.50 cache reads.

**"Equal rates mean an equal bill for the same text."** False. Claude 4.7 and later models and Claude Mythos Preview run a newer tokenizer, which helps their performance but turns a given text into about 30% more tokens, varying with content and workload shape. Claude Sonnet 4.6 and earlier models use the previous tokenizer.

**"Older Opus models are the cheap option."** False. Claude Opus 4.1 and Claude Opus 4 list $15 input, $75 output, $18.75 and $30 cache writes, and $1.50 cache reads. Both are retired, except on Claude Models on Google Cloud (Google managed) and, for Opus 4.1 only, Bedrock.